# The Claude Usage & Cost Admin API: Core Concepts

An organization that builds on the Claude API can read its own usage and cost records programmatically through the Usage & Cost Admin API. Teams use it to watch consumption patterns and optimize costs, to allocate expenses across teams or projects by workspace, to measure and improve cache efficiency, and to produce financial reports such as executive summaries, budget reports and chargebacks.

The API is divided into two main endpoints. The **Messages Usage API** counts tokens and offers flexible grouping of those counts. The **Cost API** reports money, giving financial data in USD with breakdowns by service.

## Time buckets

The Messages Usage API reports consumption in *time buckets*. A bucket is a fixed interval that holds aggregated usage, so a daily bucket sums up one day of activity. When the Claude Cookbook's Python examples ask for daily buckets, they first move their timestamps to the start of the UTC day so that the requested range lines up with bucket boundaries:

```python
from datetime import datetime, time

start_of_today = datetime.combine(datetime.utcnow(), time.min)
```

## The four key metrics

Token consumption in a bucket is described by four fields:

- `uncached_input_tokens` counts new input tokens, such as prompts and system messages.
- `output_tokens` counts the tokens in Claude's responses.
- `cache_creation` covers tokens that were cached for reuse.
- `cache_read_input_tokens` counts previously cached tokens that were reused.

Three of the four fields describe the input side, split by how the cache was involved. That split is what makes cache analysis possible: an analyst can see how much input was new, how much was stored for later, and how much came back out of the cache.